# Choosing a diagnostic command in Claude Code

Claude Code has several built-in checks, and the right one depends on what still works and what you suspect. Commands that begin with a slash are typed inside a running session. Commands that begin with `claude` are typed in your shell.

| Situation | Run | Where |
| :- | :- | :- |
| A session opens, something is off, and the cause is unclear | `/doctor` | Inside the session |
| `claude` won't start at all | `claude doctor` | Shell |
| You want to see the status of MCP servers | `/mcp` | Inside the session |
| CPU or memory use is high and an extension may be to blame | `claude --safe-mode` | Shell, as a restart |

**Cause unknown.** `/doctor` runs an automated check that covers four areas: the installation, settings, extensions, and context usage. It also proposes fixes that it can apply itself, and it waits for your confirmation before applying them.

**No session available.** A slash command needs a session to run in. When Claude Code fails to launch, use the shell form:

```bash
claude doctor
```

**A question about MCP.** MCP (Model Context Protocol) servers are one kind of extension to Claude Code. `/mcp` is the command that checks their status.

**High resource use.** Restart Claude Code with the `--safe-mode` flag to test whether a plugin, an MCP server, or a hook is consuming the CPU or memory:

```bash
claude --safe-mode
```

Compare usage with what you saw before the restart. A drop points to one of those three kinds of extension, and the next job is to debug your configuration to find the specific one.